For cited financial research inside Claude, the Claude marketplace carries an entry that covers stock research, market data, sentiment, fundamentals, transcripts of earnings calls, SEC filings and financial news. By the provider's own description, each answer comes with citations and each claim can be traced back to a real source. That entry is Bigdata.com, and its page is claude.com/marketplace/plugins/bigdata.